**Keeping Claude's output on-brand across an organization**

A design team that wants every department's Claude output to follow the same brand rules can package those rules as a shared skill, a reusable command that colleagues call by name. The work happens in Claude Cowork, where Claude reads the team's brand docs and produces a skill called /on-brand. Claude Academy walks through this workflow in a use case with an estimated time of 15 minutes, titled "Encode the brand as a skill."